**Collecting a finished report after an agent run**

For a Managed Agents agent to deliver a report that your application can fetch, the agent has to save it in `/mnt/session/outputs/`. Files written there become available for download through the Files API. When many sessions have run, a filter keeps the file list down to the session you care about. That filter is in beta, so it requires a Managed Agents beta header and, in the Anthropic SDKs, the beta Files namespace (`client.Beta.Files` in Go, for instance). Its name is `scope_id`.